**How to open Analytics Chat in Claude and ask about usage**

Analytics Chat is a feature of the Claude Enterprise plan in which Claude answers questions about your organization's usage. These steps take you from checking access to asking a follow-up.

1. **Check your access.** Look under Analytics in Claude for the All activity view. If you can see that view, you have access to Analytics Chat. The feature is on by default on the Enterprise plan.
2. **Go to the Analytics page.** Select Analytics in the left sidebar. Analytics Chat is located on this page.
3. **Open the tab.** Select the Analytics Chat tab.
4. **Ask about usage and read the reply.** Claude answers with a chart, a table or a stat card, and it adds a short written summary. Expect both the display of the data and the brief text.
5. **Ask the next question in the same conversation.** Follow-up questions keep the context of what you have already asked, so you can drill into a result without starting over.

The route to remember has two selections in a fixed order: first Analytics in the left sidebar, then the Analytics Chat tab.